The settings screen of a spreadsheet add-on for inventory planning has a slider labeled "reasoning allowance" and a checkbox labeled "show complete reasoning." Its developer is adding Claude Fable 5 and Claude Mythos 5 and wonders whether each model needs its own version of that screen.

One version covers both, because thinking works identically on the two models. Adaptive thinking is the only type of thinking they offer. Extended thinking budgets are not available, so the slider has no budget to set. Thinking output is summarized only, so the checkbox could display a summary but never the full text, and its label should say so.

The overlap extends to prompts and scaffolding: a single guide of prompting and scaffolding patterns applies to both Claude Fable 5 and Claude Mythos 5.